**Java newcomer to the Claude API here. My tool runs a long export, and I'd like to reply "not done yet". Do I assemble JSON strings for that?**

There's no need, because the Java SDK has a builder for each part of async tools, the Messages API feature you're describing. The client, with 10 retries:

```java
AnthropicOkHttpClient.builder().fromEnv().maxRetries(10).build()
```

The wait tool, which has to be declared in `tools`, is built first and then wrapped in a `ToolUnion`. The 600-second maximum is written as `600L`:

```java
ToolUnion.ofWaitTool20261101(WaitTool20261101.builder().maxWaitSeconds(600L).build())
```

Your "not done yet" reply is a `tool_result` made with `ToolResultBlockParam.builder()` plus `.status(ToolResultBlockParam.Status.RUNNING)`. When the export finishes, send another `tool_result` for the same call. Leave `is_error` off any block that has a status.